Anthropic Interviewer is a research survey tool from Anthropic. It runs on Anthropic's consumer products, a group that includes Claude Free, Claude Pro, and Claude Max. The tool is not currently offered on Anthropic's commercial products, such as Claude for Work and the Anthropic API, so interview sessions take place only on the consumer side of Claude.